**Does `/logout` in Claude Code kill my session on the Claude apps gateway server as well?**

With the gateway server built into the `claude` binary, no. Running `/logout` deletes the gateway credential from your machine. Ending the session on the server at sign-out would need a `revocation_endpoint`, an address a gateway can advertise in its discovery document for that purpose, and the built-in server advertises none. Signing out from it therefore ends the session on your machine only. An operator who needs to force sessions out server-side does it with JWT secret rotation.